Halfway through a long session in a text-adventure game, a player's move is declined by `claude-fable-5-1`. The player shrugs and types "look around the tavern," and that is declined too, as is everything after it. The game resends the whole history to the Claude API on each turn.

The history is the cause. As long as a conversation holds the declined turn, the same model, here `claude-fable-5-1`, keeps returning refusals (`stop_reason` of `refusal`), however mild the newer turns are.

The game's developer has three ways out. The declined turn can be dropped from the conversation, or it can be rephrased. If the request was retried on another model and that model answered, play can continue on that model. A game built on message threads handles this differently: the fix there is to start another thread.